**What's actually inside the citation data Claude returns for a PDF on Amazon Bedrock? Just the file name?**

It holds more than that. With `"citations": {"enabled": True}` set in the document dictionary, Claude's response includes citations content parts alongside the regular text parts. These citations content parts are structured data describing where Claude found supporting evidence for each statement. The details include the specific document, the page numbers, and the exact text that influenced the response. Suppose you send `earth.pdf` and ask "How were Earth's atmosphere and oceans formed?" The citations content then identifies that document, the pages on which the evidence appears and the wording Claude drew on, so a reader can find the passage and compare it with the answer.